A file called `auto-archive-newsletters.ts` says what it does, as do `daily-summary.ts`, `package-tracking.ts` and `boss-urgent-watcher.ts`. Each uses hyphen-separated lowercase words, known as kebab-case, and describes the purpose of an email listener. Claude is told to name listener files this way by the listener-creator skill, which belongs to the Email Agent Demo in Anthropic's claude-agent-sdk-demos repository.